**Q: Writing a custom IAM policy. Which actions manage storage destinations for Enterprise Frontier Safeguards on Claude Platform on AWS?**

Six `aws-external-anthropic` actions cover storage destinations for Enterprise Frontier Safeguards (EFS, in beta). Allow each on `Resource: "*"`:

| Action | What it permits |
| --- | --- |
| `RegisterAccountExternalStorage` | Connecting a destination |
| `ActivateAccountExternalStorage` | Running **Test setup** |
| `GetAccountExternalStorage` | Viewing one destination |
| `ListAccountExternalStorages` | Listing your destinations |
| `UpdateAccountExternalStorage` | Changing the display name |
| `DeregisterAccountExternalStorage` | Deleting a destination |

The list action ends in the plural `Storages`, while the other five end in `Storage`. These six are only the storage part of the policy, and EFS setup needs further actions, such as `GetAccountPrograms` and `UpdateComplianceSettings`.